**Does an upgrade from Sonnet 4.6 require a prompt rewrite?**

Prompts already in production on Claude Sonnet 4.6 do not need to be rebuilt before a first trial on the newer Sonnet model, because they work well there without modification. The model in question is Claude Sonnet 5. A developer who runs a coding assistant or an agent has extra reason to try it, since coding and agentic work are its particular strengths. Some behaviors might still need adjustment after the trial.